`prefix_diff.py` accepts a capture file as its argument: one Claude API conversation in `.jsonl` form, one request body per line, in send order.

```text
python3 shared/preserved-thinking-migration/prefix_diff.py captures/conversation-0001.jsonl
```

The Python script compares each request with the one after it to find edits that would invalidate `thinking` blocks on preserved-thinking models such as Claude Mythos 5.2 or Claude Haiku 5.5. It ignores the same differences that the API ignores, for example `cache_control` markers and key order.